Margit is an engineering lead planning how her company will hear about organization-wide problems, such as an external key failing, without someone checking by hand. Before she schedules the work, she wants to know whether anything could rule the approach out.

The Claude API feature she is looking at is organization webhook endpoints: destinations owned by the organization that receive events such as `external_key.failed`. Two conditions matter for her plan. First, the feature is in beta, so each request, including updates via `POST /v1/organizations/webhooks/{webhook_endpoint_id}`, must include `anthropic-beta: webhooks-2026-10-07`. Second, it is not available to organizations with HIPAA readiness enabled, so she should confirm whether that setting is on for her organization. Anthropic must also turn the feature on for her organization; until then, requests return `404`.